**Q: Our business rules live all over the place: some in route handlers, some in services, some in background jobs. What does Datadog suggest doing about that before agents work on it?**

The Datadog team's advice, from its experience building Temper (its kernel that verifies and deploys agent-written specifications), is to make the control logic explicit. Pull the state machine, meaning the system's states and the transitions between them, out of routes, service methods and background jobs, and turn it into data. The form the team recommends is "a transition table an agent can read, modify, and hot-reload under policy." The words "under policy" are part of the recommendation: agents change the table within the rules that the policy sets.